Sales rep Fatima asked Claude in Chrome, the browser extension for paid subscribers, to organize her Google Drive and flag anything it thought she should delete. It found several sets of duplicate proposals. She is about to say "remove them," assuming she will get a confirmation for every file.

That assumption is unsafe, because Claude may not ask again for each file. The moment to check is now: Fatima should read through the list of flagged files before asking Claude to remove duplicates. The safer practice is then to have Claude move the files to the trash, with a prompt such as "Move the duplicates to the trash and keep the most recent version of each," and to empty the trash herself.